Dmitri's garden center chatbot always hands Claude five passages, even when a customer's question barely matches any of them. He wants weak matches dropped. The Python `VectorDB` class in the Claude Cookbook's retrieval augmented generation guide (published July 2, 2024) applies both a count limit and a score floor through `search(query, k=5, similarity_threshold=0.75)`.

The method embeds the query with Voyage AI's `voyage-2` model, then scores and ranks every stored chunk:

```python
similarities = np.dot(self.embeddings, query_embedding)
top_indices = np.argsort(similarities)[::-1]
```

Walking from the highest score to the lowest, it keeps chunks whose similarity is at least the threshold and stops once it has `k` of them. Each result is a dictionary with `"metadata"` and `"similarity"`. Dmitri may therefore get fewer than five results. If no data has been loaded, `search` raises a `ValueError` reading "No data loaded in the vector database."